**Questions and answers: coming back to an idle Claude Managed Agents session**

These answers apply to Claude Managed Agents, which is in beta (header `managed-agents-2026-04-01`). A session is idle when the agent has stopped and is waiting for input.

*Do I need a special step to continue a session I started earlier?*
No. Sessions persist between interactions, and an ordinary `user.message` event picks the work up again. Save the session's ID and pass it when you return. In the Python SDK, with the saved value in `stored_session_id`:

```python
client.beta.sessions.events.send(
    stored_session_id,
    events=[
        {
            "type": "user.message",
            "content": [{"type": "text", "text": "Add a changelog entry for your edits."}],
        },
    ],
)
```

*How long does the conversation stay available?*
The history remains until you delete the session.

*Will the packages and files from last time still be there?*
They will be within a limited window. Each time a session goes idle, Claude Managed Agents takes a checkpoint of its sandbox. The checkpoint holds the complete sandbox state: the filesystem, the installed packages, and whatever files the agent created.

*How long is that window?*
It lasts 30 days, counted from the creation of the sandbox.

*Does using the session every day keep the sandbox state longer?*
It does not. Activity has no effect on the deadline.

*What happens if I resume after the 30 days?*
The session starts from a fresh sandbox. The earlier files, installed tools, and other sandbox state cannot be recovered, although the conversation history is still in place.

*How do I keep the results I care about?*
Ask the agent to write important artifacts to outputs before the window closes.